**The proxy never reports that it started**

After editing a file in `config/`, a developer at a landscaping firm recreates the containers of its Claude Enterprise MCP tunnel on Docker Compose. The tunnel links Claude to a crew-scheduling server. The log output appears, and she needs to know whether it signals success.

The line to look for in the `mcp-proxy` log is `mcp-proxy listening`. If it is missing, she first stops the tunnel client so that this host takes no requests:

```bash
docker compose stop tunnel-client
```

She then corrects the error and repeats the full recreate command from the deployment directory:

```bash
docker compose stop tunnel-client &&
  docker compose up -d --force-recreate mcp-proxy tunnel-client &&
  sleep 5 && docker compose logs mcp-proxy
```

Once the log shows `mcp-proxy listening`, the next check is the tunnel client's log.